Strict filtering can take an option away from a gateway's users. Someone who truncates a conversation on a Claude model with preserved thinking ends up with kept turns whose thinking fails the Claude API's prefix check, and sending `"drop_block"` is one remedy. A gateway that lets through only the fields it recognizes blocks that remedy until its list is extended. The gateway's operator should add `thinking.block_binding`, and should accept the `thinking-binding-controls-2026-08-01` beta inside the `anthropic-beta` header.